AppFolio's platform-first AI strategy centralized critical functions such as ML ops (machine learning operations), security, and data governance, creating a foundation that any team could use safely. Chief Scientist Christfried Focke explained the effect in Anthropic's case study: "It's made it less onerous on our developers who may not be ML experts." He said those developers can now implement AI in a safe and sustainable way, which accelerated AppFolio's impact on customers.